**Finding the message text in a Bedrock session event**

The words a user sent are nested one level down in Anthropic's sample `user.message` event for a Claude Managed Agents session on Amazon Bedrock, delivered by the beta Stream Events endpoint. The sentence "Summarize claim 2291." is the value of a `text` key inside a block, and that block declares its kind with `"type": "text"`:

```json
{"text": "Summarize claim 2291.", "type": "text"}
```

Code that reads such an event iterates over a list of blocks to reach the text, and the top-level field containing that list is `content`.